**Q: I assumed an orchestrator team in Claude Managed Agents changes the bill because the workers read less than one big agent would. Is that right?**

No. On the authors' runs of the Claude Cookbook orchestrator-pattern notebook, made before it moved to the `multiagent_20261001` type, both arms did nearly the same amount of reading. One arm was the split team (a frontier orchestrator plus cheap workers), and the other was a solo frontier agent held to the same verification standard. Two things differed: the rate at which the reading was billed and the shape of the work. The team's twenty lookups ran as parallel worker threads at the cheap rate. The solo agent worked through them serially inside one frontier-priced context.